**Q: Abstract descriptions of tool calling lose me. Can someone walk through one concrete round trip with Claude?**

Take a weather lookup. Your server sends Claude the message "What's the weather in San Francisco?" along with a tool schema, meaning a description of a function Claude may ask for, in this case `get_weather`. Claude replies with a `toolUse` request that names `get_weather` and supplies the location parameter. Your server then runs its own function, fetches the weather data, and gets a value such as "Sunny". Finally, the server sends that result back to Claude. Claude picked the tool and its input, while the fetching happened on your server.